Setting the lowest-scoring train cases beside a couple of the highest-scoring ones helps isolate the behavior that most often drags down an eval's target metric for a Claude-powered app. The finding leads to one unified diff, which may touch several places as long as no hunk strays from that behavior. It can also lead to no diff, with a statement that even a complete fix would be lost in the noise floor of chance variation. In hill-climbing, this work belongs to the analyzer subagent.